Backstage tours at a regional theater are booked by text message. The booking succeeds and the result has gone back to Claude, but the developer passes the whole follow-up response object to the SMS sender when all he wants is the sentence for the patron.

In the Claude Messages API, that sentence lives in a text block inside the response's `content` array. Once `claude-opus-5-6` has received the `tool_result` block, which reports the tool's output, the single-tool flow ends with `stop_reason` set to `"end_turn"` and a natural-language answer.

With the Python SDK, where `followup` is the return value of the second `client.messages.create` call, find the block by type and read its `text` attribute:

```python
final_text = next(block for block in followup.content if block.type == "text")
print(final_text.text)
```

Note that `final_text` is the block, and `final_text.text` is the wording to send.